**Looking up the history of a deleted memory**

After a memory has been removed from a memory store, its history can still be requested through the Claude API using the memory's `mem_...` ID. The response covers that one memory and, while its versions are retained, contains the entry that records the removal, the one with `operation` set to `deleted`.

```
GET /v1/memory_stores/{memory_store_id}/memory_versions?memory_id=mem_011CZkZ9X2dpNyB6YbtxvB6e
```

The same request shape lists the versions of a memory that still exists. The filter is `memory_id`, an optional query parameter on the beta List Memory Versions endpoint.